**`gatewayInternalNetworks` and where Claude Code signs in from**

`gatewayInternalNetworks` is a managed setting that declares a network block for a Claude apps gateway, and Claude Code then signs in only from within that block. A machine arriving from a VPN address pool, a container or WSL2 NAT segment, or someone else's network gets `Claude Code only signs in to <host> from inside its declared network <block>`. The developer should run `/login` from the host OS on the company network. If the reported address is also your organization's own public space, replace the gateway's entry with a block covering both, up to `/8`.